**Reading the result of a fallback credit**

A platform administrator, Gareth, reconciles monthly API spending for a university lab. Retries after refusals carry a refund code, and he wants to know for each one whether billing was adjusted. One retry reports success yet shows no change in cost.

In the beta Claude Messages API (POST `/v1/messages`), that code is the `fallback_credit_token`, which refunds the cache-miss cost of retrying a refused request on the fallback model. The result appears in `usage.fallback_credit.status`, distinguished by `type`. With `"redeemed"`, the retry is billed as if the conversation had been on the retry model all along. This holds even when the resulting shift is zero because there was nothing to move, which explains Gareth's puzzling case. With `"not_applied"`, no reprice was applied and `reason` says why:

```json
"fallback_credit": {"status": {"type": "not_applied", "reason": "expired"}}
```